**Q: My manager wants a two-minute summary: what is the Docker Compose option for MCP tunnels on Claude Platform, how do we get in, and can it grow past one machine?**

The Docker Compose install deploys the MCP tunnel stack as hardened containers on a single host, such as a VM. MCP tunnels on Claude Platform are in research preview, so the first step is to request access at https://claude.com/form/mcp-tunnels.

One machine is the starting point and not a ceiling: for availability, you can replicate the same configuration across multiple hosts. Your manager should also know that the compose file is one reference approach, and your team is responsible for adapting it to your organization's security requirements. Claude Enterprise has separate guidance for MCP tunnels.